**`egress.gateway.apiServerPort`**

`egress.gateway.apiServerPort` is a value in `cma-values.yaml` for the egress gateway, the sandbox proxy of self-hosted Claude Managed Agents on Kubernetes. Set it when the cluster's API endpoint uses a port other than 443. This command prints the endpoint's addresses and port:

```bash
kubectl get endpoints kubernetes -n default
```

One exception applies: where Amazon VPC CNI enforces network policy, leave `apiServerPort` at `443`.